For requests that go to Amazon Bedrock's `bedrock-mantle` endpoint, a C# application needs the Bedrock package of the Anthropic C# SDK, which is published on NuGet as `Anthropic.Bedrock`. Configuration can be passed in a `MantleAwsClientOptions` object, or that object can be left out, since it is not required. The class that accepts it and serves this endpoint is `AnthropicBedrockMantleClient`.